**Q: I'm on the data team and need credentials for the Claude Enterprise Analytics API. Who do I ask, and what exactly do I ask for?**

Ask your organization's Primary Owner. That person can create the key under Organization settings > API, and the key needs the `read:analytics` scope. A request you could send: "Please create an API key with the `read:analytics` scope in Organization settings > API so I can query our usage data."

With that key you can call the Analytics API, the programmatic way to retrieve your organization's Claude usage and cost data, such as users ranked by dollars spent or cost trends by model.